# Worked example: reading one Claude for Excel turn in a Claude Enterprise collector

An analyst in a Claude Enterprise organization signs in to Claude for M365 with OAuth, attaches one file in Excel, and sends a 5,200-character prompt. An administrator has already pointed the add-in at the organization's OpenTelemetry collector.

**Step 1: list the spans.** A turn can produce up to six types: `agent.query`, `agent.stream`, `agent.compaction`, `agent.tool_execution`, `agent.subagent_stream`, and `file.upload`. The root, `agent.query`, is the parent of `agent.stream` and `agent.compaction`. One tool span here hangs under `agent.stream`. Another hangs under `agent.query`, because that tool started after its model call had ended.

**Step 2: find who and what.** This sign-in path records prompts, tool inputs and outputs, and document URLs. It adds user identity as `user.email`, `user.account_uuid`, and `organization.id`.

**Step 3: read the prompt.** On `agent.query`, `user.message` is cut at the default cap of 4,000 characters and ends with `…[truncated]`, while `user.message_chars` holds the original length, 5,200. The same per-attribute cap covers reply, tool-input, and tool-output attributes. The `otlp_attr_max_chars` key, a positive integer, sets a different cap. Since values are clamped to the range 256 to 32,000, a setting of 50,000 acts as 32,000. Check the collector's and tracing backend's limits first: many backends truncate or drop oversized attributes at ingest, and a dropped span is lost from the audit trail.

**Step 4: interpret the attribute marks.** Attributes marked *content*, such as `user.message` and `document.url`, hold user-generated data. Those marked *managed settings document only* do not appear here. They go only to a collector delivered by an administrator-managed settings document, such as the one Claude for Government delivers, and only when the administrator selected that attribute's category.